# Design note: a Claude apps gateway with a Bedrock upstream after 2.1.314

**Context.** A platform team runs a Claude apps gateway with several upstreams, the destinations that the gateway sends developers' requests to. One is Amazon Bedrock. Claude Code 2.1.314 (October 30, 2026) made four changes that bear on this design.

**Routing.** Upstreams gained an optional `groups` list of identity provider (IdP) groups. Only developers in a listed group are sent to that upstream. The rule also applies on failover, so the design cannot count on a group-limited upstream as a fallback for developers outside those groups.

**Guardrail logging.** Bedrock upstreams gained `guardrail_trace`, which logs which Amazon Bedrock guardrail filter fired on a request. The log leaves out the matched text: operators learn the filter, not the words that tripped it.

**Idle conversations.** Idle compaction summarizes a conversation of 200K+ tokens that has been left idle, and the summary is used on the next message if the prompt cache has expired. The release brought the feature to VS Code and to Claude Desktop's Code tab. It also extended it to Bedrock, Vertex, Foundry and LLM gateways, on the condition that the one-hour prompt cache is on, and to subscribers who have telemetry turned off.

**Model restrictions.** The team narrows model choice with `availableModels`; `deniedModels` and `ANTHROPIC_DEFAULT_OPUS_MODEL` matter in the same way. If any of the three leaves just an older Opus model, or no Opus model, a flagged request no longer ends in a refusal. Version 2.1.314 changed it to retry on another model.